The `notebook-review` command in anthropics/claude-cookbooks, Anthropic's Claude Cookbooks repository on GitHub, ends by telling Claude where to deliver its review of Jupyter notebooks and Python scripts. The review is to be posted as a comment on the pull request, using this command:

```bash
gh pr comment $PR_NUMBER --body "your review"
```

That closing instruction is set in bold and marked IMPORTANT.